**Q: Deployment fails. What does the `enterprise-devops` orchestrator agent do?**

It has a Rollback phase for that case. The example deployment-orchestrator agent, defined in `agents/orchestration/deployment-orchestrator.md` of the sample `enterprise-devops` plugin (plugin-structure skill, Anthropic's plugin-dev plugin), lists Rollback as its fifth and last phase and marks it "(if needed)". The phase has four tasks:

- Detect failure conditions
- Execute rollback plan
- Restore previous state
- Notify stakeholders

Recovery is therefore paired with communication: notifying stakeholders is a task of the phase, alongside restoring the previous state. The rollback strategy itself is calculated much earlier, during the Planning phase that opens the process.